A Claude user who wants prediction market data from Kalshi, Polymarket and other venues in one normalized form can find a connector for it in the Claude marketplace. Discovering markets, classifying them, and reading their pricing, open interest and volume all fall within its scope. The connector is called Lukka Prediction Markets Data MCP.